Long waitlists, limited caseloads and would-be clients who give up waiting are the results that Anthropic attributes to the way law school clinics are staffed. In its account, 5–10 students report to a single supervising professor, juggle a handful of cases each with their classes, and are replaced every semester, while status updates, first drafts, intake write-up and research starting points take time away from client advice. This capacity problem is the one that the README of the Claude for Law School Clinics plugin sets out to address.